The head of revenue operations at a growing company wants routine sales and marketing work to run automatically, and she would like to set up that automation by describing it in a conversation.

Her team's CRM (customer relationship management system) is Clarify, and the Clarify plugin in the Claude marketplace lets users build and configure Clarify Agents from Claude. The listing says these agents can "automate your entire GTM motion." GTM stands for go-to-market, the work of bringing a product to customers; the claim about its scope is the listing's own. Three of the plugin's tools concern agents:

- `create-or-update-agent`
- `get-agents`
- `delete-agent`

One tool name covers both creating and updating, and the others cover getting and deleting agents. With Clarify connected to Claude, she describes in natural language the Clarify Agent she wants to build or configure.